A release manager's Claude Code add-on checks shell commands before they run. For the case where that check breaks, he wrote fallback code that repeats the same slow work, and commands still slip through.

The fallback is a mod's `.catch` handler, which Claude Code calls when the hook it's attached to fails. That handler has a shorter time limit of its own. If it throws or times out, Claude Code skips the hook as if it had no handler, and when the guard hook hadn't called `next`, the command goes on as it would without the mod.

A handler that answers directly avoids the slow work. Here `guard` is his checking function:

```javascript
on('tool.call', { tool: 'Bash' }, guard).catch(async ($, e, next) => {
  if (next.called) return next(e)
  return { deny: 'The check failed, so this command was not run.' }
})
```